Removing one particular Claude Tag session that began in Slack takes the session's ID and a DELETE request. An Enterprise organization sends that request, with the ID, to a Compliance API endpoint, which was in beta when Anthropic announced it on December 4, 2026. Any output from the session that isn't saved yet is lost, and the session can't be brought back afterward.